# Retrospective: two false starts while adding a `wag` credential

This illustrative review follows a team that connected a Claude Managed Agents agent to a ticketing MCP server with a workload authorization grant (WAG). WAG is a beta feature, available by request, that lets an agent authenticate as itself with no stored secret. It is configured as a `wag` credential inside a vault.

**False start 1: the wrong kind of key.** The setup job ran with an Admin API key, which this setup does not support. The accepted methods are CLI sign-in, Workload Identity Federation, and a Developer API key. The caller also needs permission to create vaults and credentials in the workspace where the agents run. The `developer` organization role carries that permission in the Default Workspace, and the Workspace Developer role carries it in any other workspace.

**False start 2: `auth` piped to the CLI.** The job fed the `auth` object to `ant` through standard input, and some `ant` releases drop `scope` from piped input without any warning. A credential with no `scope` leaves the outcome to the authorization server, which applies its default scope or refuses the request. Even when `scope` arrives intact, it is a request, and the authorization server chooses what to grant.

**Repair.** Editing was not an option, because `mcp_server_url`, `scope` and `aud_tenant` are immutable. The team replaced the credential and passed `auth` as a flag:

```bash
ant beta:vaults:credentials create \
  --vault-id vlt_011CZkZDLs7fYzm1hXNPeRjv \
  --display-name Tickets \
  --auth '{type: wag, mcp_server_url: "https://mcp.example.com/mcp", scope: "tickets:read"}'
```

Before running it, they confirmed that `mcp_server_url` was the `https` URL declared on the agent. They left out `aud_tenant`, the optional identifier of an account on the authorization server (for example `acme-prod`), since their server did not require one.